"We only have a team ID, not a workspace ID," a developer at a telecom carrier writes in a ticket. Her older Slack bot saved team IDs, and a new script that manages Claude in Slack seems to want something else.

She already has what the query parameter needs. Slack's API calls a workspace a team, so the team ID is Slack's own workspace ID. In the Claude Tag API, a beta limited to Claude Enterprise organizations, that ID starts with `T`, or with `E` for an Enterprise Grid. It appears at `slack.workspace_id` and is what the `slack_workspace_id` query parameter takes.

A second ID exists for the same workspace. The Claude Tag API issues it with the prefix `slws_` and shows it as `id` on the workspace and as `slack_workspace_id` in request bodies and responses.